A sprint at a parcel-locker startup includes "hook up our Google bucket," but nobody has checked whether the company is eligible or who is allowed to do it.

Customer-owned storage on Google Cloud Storage keeps a workspace's Sealed Safety Data in a bucket in your own cloud account, and two of its prerequisites settle those questions. First, the organization needs access to Enterprise Frontier Safeguards (beta). On Claude Platform, an organization with access sees it on the Programs page of the Claude Console with a **Configure** button. Second, an Organization Admin in the Claude Console gets the setup file and connects the bucket.

On Claude Models on Google Cloud (Anthropic managed), that admin is someone who holds `roles/claude.admin` on the Google Cloud project whose organization will use the bucket. The task should go to that person.